At a wind turbine maintenance firm, technicians file inspection notes in German, Portuguese and Korean. An engineer building a triage agent on Claude Managed Agents has drafted a preliminary step that converts every note to English first, because she suspects that agents handle only English unless some option is activated.

That activation step does not exist. Multilingual support, Claude's ability to take input and produce output in many languages, is always on in Managed Agents, just as it is in the Messages API, and it is available for all models. Claude handles most world languages that use standard Unicode characters, so the notes can go to the agent as written, with the Korean ones in Korean script.

For reliable results, she should tell the agent explicitly which languages the notes arrive in and which language the triage report should use. Since performance varies by language, each of the three deserves a test.